A maintenance planner skims dozens of closed jobs each week. They all show as complete, and she wants a way to spot the ones where the technician knew the trouble would come back.

The breakdown-diagnosis skill in Anthropic's Claude for Manufacturing plugin looks at wording for this. It tells Claude to read what a close-out note (the prose written when a maintenance work order is closed) actually says, including the throwaway words. Its reference names "again" as the single highest-signal word in such a note. It places these alongside it: "still," "same as last time," "temporary fix," and "needs proper repair when we have time." Each is a technician saying that the problem is unresolved. In the reference's sample note, "Bearing was hot, replaced, coupling was misaligned again," the last word marks a recurring root cause that nobody has acted on.